**Act on its own appears selected before you choose**

**Act on its own** is what the claude.ai settings page shows as selected for PR Steward before you have picked any option. The display doesn't reflect the behavior yet. Until you choose an option under **PR Steward** in **Settings > Code**, PR Steward, the Claude Code agent that works on GitHub pull requests you open, follows each repository's own setting.